**On-demand compaction beta: scope and availability**

The on-demand compaction beta, `compact-2026-09-04`, serves two designs in the Claude API: background compaction and keep-tail compaction. For each it supplies an append-only form, meaning one that changes nothing already sent, which is what preserved thinking on models like Claude Mythos 5.2 and Sonnet 5.5+ rewards. Supported models and platforms are named on the Compaction and preserved thinking page, and availability should be confirmed there before building on the beta.